**Our Git server is on an internal network. What extra setup does self-hosted Claude Managed Agents need?**

The hostname resolves to a private address. Is listing it as an allowed host sufficient?

**Answer:** There's one more step, and it depends on who controls the hostname's DNS records.

If you control them, keep the hostname in `git.allowed_hostnames`, the list of Git hosts that sessions may use, and also add it to `git.private_hostnames`. Write the `git.private_hostnames` entry without a port.

If someone else controls the DNS records, use the host's IP address. Put the IP address in `git.allowed_hostnames`, and use it in the repository URLs that you attach to sessions.

In either case, apply the change after editing the server's settings file.